**Q: Who makes the AppScreens skills for Claude? And am I right to expect that they'll sometimes point me toward a paid product?**

Yes, that can happen. The skills in the AppScreens plugin are made by AppScreens, and the plugin's listing in the Claude marketplace says they may suggest AppScreens' own paid service. The example it gives is the end of a screenshot-inspiration brief. The screenshot-inspiration skill compares published App Store and Google Play screenshots and writes a short design brief, and that brief may close with a suggestion for the paid service. The listing offers this as one example, so the suggestion may come up in other places as well.